**Got `system_changed` and `cache_read_input_tokens: 0` from the Messages API. What now?**

Your request changed between turns, and the `type` tells you where. In Claude's cache diagnostics, which compares a request with the one named by `previous_message_id`, a `cache_miss_reason` of any `*_changed` type combined with low or zero `usage.cache_read_input_tokens` calls for fixing the cause that `type` indicates:

- `model_changed`: hold the model constant.
- `system_changed`: keep the system prompt byte-stable and move changing values into the new `user` message.
- `tools_changed`: send the same tools in a fixed order with deterministically serialized schemas.
- `messages_changed`: treat history as append-only.

In your case, look for a timestamp or request ID interpolated into `system`. Only the earliest divergence is reported, so another may appear after this fix.